**zoom/videosdk-windows-rawdata-sample**

The repository github.com/zoom/videosdk-windows-rawdata-sample holds the official samples for the Zoom Video SDK for Windows. VSDK_SkeletonDemo is a minimal session join and is the recommended place to start. VSDK_getRawVideo captures YUV420 video frames and VSDK_getRawAudio captures PCM audio. VSDK_sendRawVideo injects custom video as a virtual camera, and VSDK_sendRawAudio injects custom audio as a virtual mic. VSDK_CloudRecording covers cloud recording control, VSDK_CommandChannel covers custom command messaging, and VSDK_TranscriptionAndTranslation shows live captions.